# Smart reports on Claude Enterprise

Smart reports are a Claude Enterprise feature for studying how a team uses Claude. A report describes the work that is getting done, states what that work costs at list price, points out where sessions run into friction, and identifies repeated patterns that are worth packaging as shared skills.

The analysis starts from transcripts. Claude reads a sample of the transcripts that fall within the report's scope, so the findings rest on a sample and not necessarily on every session. It sorts those transcripts in two ways, into workstreams and into types of outputs, attaches spend to each group, and writes up what it found.

Those two groupings show up as sections of the finished report. Workstreams shows what the group used Claude for most, measured by sessions and by spend, with the two measures placed side by side. A reader can therefore compare how often the team turns to Claude for a kind of work with how much that work costs. Deliverables produced groups sessions by the type of output they produced, for example analysis, documentation, content drafts, and code. A related section, Task outcomes, shows what each session produced.

The purpose of the feature has a firm boundary. Smart reports help an organization understand its adoption of Claude and plan its investment in Claude. They aren't designed for evaluating individual performance or making employment decisions, and they should not be used that way.